Amara wants a second opinion on accessibility each time Claude Code finishes editing her front-end components. Today she copies the diff into a separate chat, reads the critique and pastes it back. She would like to automate the loop but has never seen one wired up.

Hooks are the Claude Code mechanism for running your own code at specific points in Claude's loop, and the security-guidance plugin shows the pattern she needs. Its code is a working example of running a separate model call from a hook and feeding the result back to the session. It lives under `plugins/security-guidance` in the `anthropics/claude-plugins-official` GitHub repository:

```text
https://github.com/anthropics/claude-plugins-official/tree/main/plugins/security-guidance
```

The closest match to her idea is the plugin's `Stop` hook. It sends the turn's diff to a separate Claude review in the background, and Claude is re-prompted with any findings.